Claude API prompt caching has a cost effect and a latency effect, and the first does not guarantee the second. With a short prompt, the time saved by skipping the cached prefix can be too small to measure even when the cost saving is large. If timings do not move for a given workload, caching is not a latency lever there. Whether to keep it then becomes purely a question of cost.